The Scalable Capital plugin is an entry in the Claude marketplace on claude.com that connects Claude to Scalable Capital. Its listing sums up the purpose in one line: "Explore your Scalable Capital portfolio, research securities and manage your investments." The plugin therefore covers three kinds of activity: looking through a portfolio held with Scalable Capital, researching securities, and managing investments. Users install it from the listing's "Add to Claude" link.